Column widths in a PowerPoint table are set in the slide's OOXML markup by `<a:gridCol w="...">` entries, measured in a length unit called EMUs and grouped in an `<a:tblGrid>`:

```xml
<a:tblGrid>
  <a:gridCol w="2000000"/>
  <a:gridCol w="1200000"/>
  <a:gridCol w="1200000"/>
  <a:gridCol w="1200000"/>
</a:tblGrid>
```

Before the grid sits `<a:tblPr firstRow="1" bandRow="1">` containing an `<a:tableStyleId>`, and after it come the row definitions. All three parts are enclosed in the table element, `<a:tbl>`, according to the basic table structure in the PowerPoint XML Reference of the pitch-deck skill in anthropics/financial-services.